Tomasz is a skeptical staff engineer at an insurance software firm. A colleague has proposed collapsing their specialist agents into one, and he worries that the decision is being made on fashion and that quality will slip without anyone noticing.

Anthropic's single agent loop kit, a starter kit for moving a router-and-subagents system toward one agent loop, takes no position in advance. Its README says: "The kit does not assume a single loop always wins. It measures."

In practice, each change is scored twice on the same eval, the set of test tasks used to grade the system: once before the change and once after. A subagent is removed only when those numbers show that its replacement holds. Tomasz can therefore ask to see the before and after comparison for each specialist agent that his colleague wants to retire.